# Troubleshooting: Missing Values for the Canvas Connector in Claude for Education

**Applies to:** Claude for Education administrators enabling the Claude LTI, the LTI 1.3 integration between Claude for Education and Canvas LMS.

**Situation:** After clicking "Enable" next to Canvas in Organization settings > Connectors, a settings modal appears and you are unsure what to enter.

**What the modal needs.** Three values are required: Canvas Domain, Client ID and Deployment ID. The two IDs are looked up in Canvas, in separate places.

*"Where is the Client ID?"* Look in Canvas under Admin -> Developer Keys. It belongs to the Claude LTI developer key created at the start of the setup.

*"Where is the Deployment ID?"* It is on the installed app rather than on the developer key page. In Canvas, follow Admin -> Settings -> Apps -> View App Configurations -> Claude LTI Settings Button -> Deployment ID. This path runs through the app configuration, so the Claude LTI should already be installed as an app in Canvas before you go looking.

*"I filled everything in. What now?"* Click "Save Changes." The integration should then show as enabled. If it does not, compare each of the three entries against its origin and check that the Client ID and Deployment ID went into their own fields.

*"I am not an administrator and have a question."* Questions about a Claude for Education plan account or the Claude LTI are best directed to your university's administrator or administrators.